Nadia distributes her event-ticketing connector by sending customers a URL to add to Claude. Its MCP App shows a seating chart from her website. Some customers see the chart, while others get a panel without it and were never asked to allow anything.

The chart is an embedded site, a website loaded in an `<iframe>` inside the MCP App's view. For custom connectors, which users add by URL, embedded sites are available to a limited set of organizations, and not in every conversation. Where they aren't available:

* Claude blocks the origins, whatever the user allows.
* Claude usually doesn't ask the user to allow the origins.
* The view opens without the site.

A customer's permission can't override this, so Nadia needs to keep a fallback in the view for those conversations.